Oskar builds software for a wedding planning agency that records its Zoom consultations with couples. His download code already sends a bearer token, yet he is still not ending up with the recording files, and he notices his HTTP client is set not to follow responses that point to another address.

That setting matches a mistake named in the Zoom plugin's recording pipeline example, part of Anthropic's knowledge-work-plugins repository. Its list of common pitfalls includes "Not handling redirect responses from `download_url`." A redirect is a response that sends the client on to a different location instead of returning the file directly, and `download_url` is the address used to download a Zoom recording file. Oskar should make his download step handle redirect responses from `download_url`, alongside the authentication it already does, before passing files on to storage.